**What counts as an artifact on a Compliance API chat message?**

*I see an `artifacts` array next to `generated_files` in my Claude Enterprise chat export. What goes in it, and why two IDs per entry?*

Artifacts are versioned documents, such as code or Markdown, that the assistant generated or updated in its response. Get chat messages lists them in the message's `artifacts` array, typically on assistant messages, whereas `generated_files` holds files created through tool use. An entry has an `id` for the artifact and a `version_id` for the particular revision, plus a `title` and an `artifact_type`:

```json
"artifacts": [
  {
    "id": "claude_artifact_01HqRsTuVwXyZa2BcDeFgH4J",
    "version_id": "claude_artifact_version_01KmNpQrSt3UvWxYz5AbCdEfG",
    "title": "Dashboard Requirements Draft",
    "artifact_type": "text/markdown"
  }
]
```

The array can also be `null`.